A fintech founder asks whether publishing more often would bring anything tangible, and, being technical, also wonders whether the vendor uses AI in its own engineering.

Anthropic's case study on Pressmaster, a thought leadership startup on the Claude Platform, touches both points. Pressmaster users reported posts that reached hundreds of thousands of impressions, along with speaking invitations and new business that came from their published perspectives. These results are what users reported, not figures promised to every customer. On the engineering side, the case study says a growing share of Pressmaster's codebase was produced with Claude Code, so the company used Claude to build its software as well as to generate content for its users.